**Q: Nobody on my team is an accountant. From what I've heard, we could still read what Grant Guardian puts out. Is that so?**

Yes, according to one of its users. Sabra Williams, IT Manager at the United Way of Greater Philadelphia and Southern New Jersey, described the workflow of Grant Guardian, the tool that the Patrick J. McGovern Foundation built with Claude to review nonprofit finances before a grant is awarded. In her words: "You simply upload a nonprofit's financial documents, and Grant Guardian automatically generates a financial report that's easily interpretable to all, even those without an extensive finance background." This is her account of her organization's experience, quoted in Anthropic's customer case study on the foundation.